Up to 90% of customer inquiries resolved automatically is the ceiling that Anthropic's customer story reports for e-commerce businesses using one Claude-powered support tool. That tool is Lyro, an AI agent offered by Tidio. Tidio is a customer service company whose platform is focused on e-commerce, and Lyro is the part of it that handles inquiries automatically.